**Needs input in agent view after a refused command**

**Needs input** is a group in Claude Code's agent view where a background session appears after it refuses `/install-github-app` or the `/mcp` settings list. Background sessions have no interactive terminal of their own, so these commands are refused while none is attached, with wording such as `Can't open MCP settings while no terminal is attached to this background session`. The listing lets you find the session, attach, and run the command again. Before v2.1.216, the session didn't appear there after such a refusal.